`ant apply`, a command of the Anthropic CLI, is the recommended route for setting up agents and environments in Claude Managed Agents (beta). The agent and environment definitions are written as files, kept in version control, and synced with the command. It takes the place of calls such as `client.Beta.Agents.Create` and `client.Beta.Environments.Create` in a C# application. Those methods remain available for cases where creation must happen in code, and then they belong in a setup step that stores the IDs.